Braintrust's job description generator, an assistant powered by Claude, was in use by 50% of the recruiting platform's clients when Anthropic published its case study of the company. Jobs written with it received 25% more applicants. Elena Luneva, Braintrust's Chief Product Officer, gave the reason as she saw it: "Those jobs now get 25% more applicants because the descriptions are richer."